**`drop` in a `prompt.submit` hook (Claude Code mods)**

`{ drop: 'the reason' }` is the return value that stops a prompt in a Claude Code mod. A hook, the JavaScript handler a mod registers with `on(eventName, handler)`, returns it from the `prompt.submit` event without calling `next`, the function that passes an event to the next handler. The prompt isn't sent. Claude Code puts the text back in the prompt input and shows `Prompt dropped by a hook:` followed by the reason.

```javascript
on('prompt.submit', async ($, e, next) => {
  if (e.text.includes('TODO')) return { drop: 'Fill in the TODO first' }
  return next(e)
})
```